Two colleagues who build Model Context Protocol (MCP) servers want different things from the community. Lena has a vague sense that something is painful and wants to compare experiences with others. Marcus already has a fix in mind and wants people to build it with him.

SEP-1302, an MCP proposal created on 2025-08-05, defines a group type for each of them. Interest Groups (IGs) work to define the problems that MCP should solve, and they do so by facilitating discussions. That suits Lena. Working Groups (WGs) push forward specific solutions by collaboratively producing deliverables, which suits Marcus. Those deliverables take one of two forms: SEPs, the proposals of which SEP-1302 is itself an example, or community-owned implementations of the specification.

SEP-1302 is Final and preserved as a historical record, so later changes are not shown in it.